CloudTrail records expected access-denied errors when Anthropic checks a customer-managed encryption key (CMEK) held in AWS KMS. On Claude Platform and Claude Enterprise, each check adds four of them. Anthropic checks the key whenever you do any of these things:

- Verify the key.
- Attach the key to a workspace.
- View the key on claude.ai.

The errors from these checks are expected and can be filtered out.